**The whole-S&P-500 request and why it fails**

"Get all available historical data for the entire S&P 500" is an example of an oversized financial request to Claude. The sheer volume of data makes it likely to fail or to produce unusable results. A manageable request targets a peer group with defined metrics and a reasonable time frame: "Retrieve the last 8 quarters of revenue and EBITDA margin for these 5 software companies: CRM, NOW, WDAY, TEAM, and ZM."